**Q: I assume the auto-tagging in Wedia's platform is generic, so a photo of a truck just gets labelled "truck." True?**

A: No. Anthropic's case study on Wedia Group reports that Claude, as used in Wedia's digital asset management platform, describes images with domain-specific detail. For automotive clients it goes beyond identifying a truck and specifies the model, color, features and positioning. A generic label was exactly what those customers had complained about. Wedia CTO Olivier Grenet recalled them saying: "Great, you're telling me there are trucks in my images. I produce trucks, I'm aware of that. What interests me are the details like models, colors, and positioning." The case study doesn't name the Claude model version involved.